A new hire is reviewing a colleague's event-ticketing agent. It grabs the first item of each reply, saves only the visible sentences, and rewrites old messages. The reviewer wants a short checklist.

Every Claude API agent with thinking needs three habits, and this code breaks each one.

First, read content blocks by type. Checking `block.type` for `"thinking"`, `"tool_use"` or `"text"` works even when a response has no thinking block.

Second, send each response back whole. In Python that is `messages.append({"role": "assistant", "content": response.content})`. If a tool loop edits or rebuilds thinking blocks, the API returns a 400 error.

Third, only add to the message history. Preserved thinking ties each thinking block to what came before it, so earlier entries in `messages` stay as they are and new ones go at the end.